The owner of an Enterprise organization in Claude wants to pause artifact invitations to outsiders for a month, but worries that staff will have to reinvite everybody afterward.

Turning off Email invitations outside your organization, in Organization settings > Artifacts, works as a pause. Invited people can't open the artifact until the setting is turned back on. Accepted invitations aren't deleted. Pending ones keep their clock, however, and still expire 30 days after they were sent, so they can lapse during the pause.

One group isn't cut off. Colleagues invited at a domain the company has verified keep access while they're signed in to another organization under the same parent organization and Email invitations within your parent organization is on. That setting exists on Enterprise plans, and email invitations are in beta.